`client.beta.messages.create` is the Python SDK method for fallback credit, the Claude Messages API beta that discounts a retry on another model after a refusal. Each call sets `betas=["fallback-credit-2026-07-01"]` and a top-level `cache_control={"type": "ephemeral"}`. The expression `token or anthropic.omit` lets the first request, which has no token yet, share a function with the retry.

```python
def send(
    model: str, messages: list[BetaMessageParam], token: str | None = None
) -> BetaMessage:
    return client.beta.messages.create(
        model=model,
        max_tokens=1024,
        cache_control={"type": "ephemeral"},
        messages=messages,
        fallback_credit_token=token or anthropic.omit,
        betas=["fallback-credit-2026-07-01"],
    )
```